Legacy ZDR, EFS ZDR and HIPAA readiness do not cover every version of Claude's web search tool by default (ZDR is zero data retention). Starting at `web_search_20260209`, and including `web_search_20260318`, the tool is left out of all three. The cause is dynamic filtering, in which Claude writes code that narrows the results ahead of the context window. A developer can turn that filtering off from the tool definition itself, by adding `"allowed_callers": ["direct"]` to the web search tool.